**Decision guide: changing a setting in the claude-for-legal corporate-legal plugin**

**Has setup been completed?** If the plugin's config is missing, or still holds `[PLACEHOLDER]` values, the `/corporate-legal:customize` skill has Claude send the user to the setup interview with this message:

> You haven't run setup yet. Run `/corporate-legal:cold-start-interview` first — customize is for adjusting a profile you already have.

**Is the goal to change one thing?** Then `/corporate-legal:customize` is the command to use. It spares the user both a full repeat of the cold-start interview and manual YAML editing. Name a section or describe the change as the argument; the skill is meant for phrases like "update my profile", "edit my config", "customize" and "change my [thing]".

**Is the change about the company itself?** Company name, industry, jurisdictions, practice setting and stage are shared-profile items. Claude is told to write them to `~/.claude/plugins/config/claude-for-legal/company-profile.md` and to note that the change affects all 12 plugins, so any plugin reading the jurisdiction footprint sees the new value.

**Is it a board, reporting or entity matter?** Pick the matching module group:

- For the house consent format, signatory preferences or committee structure, choose Board & Secretary.
- For the reporting calendar, disclosure controls or 10-K/10-Q review timing, choose Public Company.
- For the entity table, registered agent, filing jurisdictions or annual report calendar, choose Entity Management.

Note that filing jurisdictions are an Entity Management setting, while the company's jurisdictions are listed among the shared-profile items.